The escalation-flagger skill from Anthropic's commercial-legal plugin (anthropics/claude-for-legal) also tells Claude when to leave an issue where it is: "Don't escalate things that are actually fine." A term that falls within the fallbacks documented in the team's practice profile, the file at `~/.claude/plugins/config/claude-for-legal/commercial-legal/CLAUDE.md`, doesn't need to go up to a more senior approver.